**After replacing the Claude Desktop SSH settings folder on our host, the leftover `/etc/claude-desktop-ssh.old` turns out to be a symlink. How do I clean that up?**

Confirm it first with `ls -ld /etc/claude-desktop-ssh.old`. If the output shows a link, remove it as root with a plain `rm`, and put no slash at the end of the path:

```bash
rm /etc/claude-desktop-ssh.old
```

That finishes the cleanup. The other removal steps, which close the folder to other accounts, unmount what is mounted in it, and run `rm -rf` after the host's next restart, are for an old folder that isn't a link, so you skip them here.